If a user's mid-task request seems to be skipped by an agent running Claude Haiku 5.5 or Claude Sonnet 5.5, check how it was delivered. Their training against prompt injection through tool results means that a system-role message following a tool result might be regarded as untrusted and left unheeded. Relaying user input through a mid-conversation system message in that position is therefore not dependable on these two models in the Claude Messages API. Move the words into the `user` message that holds the tool results, as a trailing `text` block.